`ENOTEMPTY` is an npm error that can appear when `npm install -g @anthropic-ai/claude-code@latest` runs over an existing Claude Code installation and npm can't move the old package directory aside. The `npm error path` line names that directory. Delete it, along with any `.claude-code-*` directories next to it, which earlier interrupted runs can leave behind. Then reinstall with the same command, or on npm 12 through the npm 12 fix (the native installer or `allow-scripts`). Confirm with `claude --version`, which prints something like `2.1.211 (Claude Code)`.